Mei writes test automation and wants her sandboxed jobs to use a scratch subfolder of the Windows temp directory. She needs to know which locations will be turned down.

Anthropic Sandbox Runtime (srt), in alpha on Windows, compares each path a session would grant with the exclusions recorded with the profile read grant:

| The path is … | a protected path | the temporary directory |
| --- | --- | --- |
| the excluded path itself | refused | refused |
| inside it | refused | allowed |
| above it | refused | refused |

Her subfolder lies inside the temporary directory, so it is allowed, while the temporary directory itself and its parents are refused. For a protected path all three positions are refused. A path above an exclusion counts because a grant inherits: an excluded store created again beneath it would carry the grant.